Windsor.ai for Social Ads is a Claude marketplace plugin that can adjust paid social advertising as well as report on it. Windsor.ai's listing says that users can set budgets, bids and targeting through the plugin. The same listing says that they can pause or enable campaigns, ad sets and ads, which are three levels at which advertising can be switched off or on.